**Q: The agent is paused waiting for my tool approval. Can I slip in a chat message before I approve? This is Claude Managed Agents (beta).**

Generally no. While a session shows `stop_reason: requires_action`, meaning a call is waiting on your client, it accepts only settle events, and a `user.message` returns a 400. Send the `user.tool_confirmation` (or `user.custom_tool_result` for a custom tool call) first, then the message. The same 400 applies when a session is paused at its budget with `budget_reached`. The settle events are `user.tool_confirmation`, `user.tool_result`, `user.custom_tool_result` and `user.interrupt`.

Async tools change one case: a session that uses them and is waiting on you usually does accept a `user.message`.